A Model Context Protocol (MCP) server can change its tools at any time. To keep such a change from altering what Claude receives partway through a conversation, a Messages API request using the beta MCP connector can pin the server's tool list. The pinned copy goes in the optional `tools` array of the server's `mcp_toolset`, and the request sends either `mcp-client-2026-11-21` or `mcp-client-2026-09-15` as its MCP beta header. Placing a prompt caching breakpoint on the toolset is handled by a separate optional field, the `cache_control` object.